### `text`, `each` or `accumulated_message`: which one do I want?

*Just starting with the Claude API in Ruby. I called `client.messages.stream` and got an object back, and examples online read it in different ways. What are my options?*

The stream object in the Anthropic Ruby SDK can be read in three ways:

- `stream.text` gives the text pieces, which is what you want for printing a reply as it arrives.
- `stream.each` yields the raw events plus helper events, such as the tool input fragments on a new stream created with `tools:`.
- `stream.accumulated_message` waits for the end of the stream and returns the final message, including its usage.

One restriction applies: `stream.text` works only before the stream is consumed and yields nothing afterwards.

```ruby
stream.text.each { |text| print(text) }
message = stream.accumulated_message
```